`parsed_output` holds the result of a `client.messages.parse()` call in the Claude TypeScript SDK. When structured outputs (responses that follow a JSON schema) are requested through `jsonSchemaOutputFormat()`, the field's static type depends on how the schema was supplied. Declare the schema with `as const`, and TypeScript derives the type from it automatically. Import or generate the schema, and the field's type is `unknown`.

```typescript
format: jsonSchemaOutputFormat({
  type: "object",
  properties: {
    title: { type: "string" },
    urgent: { type: "boolean" }
  },
  required: ["title", "urgent"],
  additionalProperties: false
} as const)

// response.parsed_output: { title: string; urgent: boolean } | null
```